**Our coding agent's tasks grew from about 20 turns to about 60. I budgeted triple the Claude API cost and we blew past it. Is billing broken?**

Probably not, because tripling assumes that every turn costs the same. Each turn of an agentic task sends the system prompt, the tool definitions and every prior turn again, so later requests carry far more input than early ones. A 40-turn task, for example, sends its first turn 40 times.

Task cost therefore grows with roughly the square of the turn count. Three times the turns points to something near nine times the cost. Prompt caching softens this by billing already cached input at the model's cache-read rate, though the resending continues.